**I'm new to long-running agents. When a fresh Claude Code session opens using the anthropics/cwc-long-running-agents setup, how does it know what happened last time?**

It reads a handoff note. The example CLAUDE.md in anthropics/cwc-long-running-agents tells Claude to read `PROGRESS.md` before doing anything else, because that file is the note left by the previous session. On a project where `PROGRESS.md` doesn't exist yet, Claude is instructed to create it right away with four sections and leave them empty:

```markdown
## Done

## In progress

## Next

## Notes
```

Reading or creating this file is the first step under the heading "Always start here".